**Creating or updating HubSpot records by a unique property**

When HubSpot CRM records should be either created or updated based on a unique property, none of the plainer batch bodies is the documented choice. Archiving sends `{inputs:[{id}]}`, updating sends `{inputs:[{id, properties, idProperty?}]}`, creating sends `{inputs:[{properties, associations?}]}`, and reading sends `{inputs:[{id}], properties, propertiesWithHistory?, idProperty?}`. For the create-or-update case, the hubspot-api skill in Anthropic's claude-tag-plugins repository points to `batch/upsert`.

```
POST /crm/v3/objects/{type}/batch/upsert
{inputs:[{idProperty, id, properties}]}
```